Clouds roll in, and an amateur astronomer cancels the observing plan that her app's agent is assembling. The app announces "Stopped" on the first quiet signal, sometimes while the agent is still waiting on a reply from the app.

After sending `user.interrupt` to a Claude Managed Agents session (beta, TypeScript SDK), the client keeps reading the event stream, and that loop has exactly two exits:

```ts
for await (const event of stream) {
  if (event.type === 'session.status_terminated') break
  if (
    event.type === 'session.status_idle' &&
    event.stop_reason.type !== 'requires_action'
  ) break
}
```

The first exit is a terminated session. The second is an idle event whose stop reason is anything besides `requires_action`. That reason means the agent is waiting on a client-side event, such as a tool confirmation or a custom tool result. The app should handle it and stay in the loop, saving "Stopped" for one of the two breaks.